Suppose a tunnel stack is live and you want its tunnel token retired. On Claude Platform, where MCP tunnels are in research preview, established cloudflared connections survive that operation, so they can keep running and drain while you redeploy using the freshly issued token. The previous token itself stops being valid when the new one is issued. An organization admin starts this from the Claude Console by opening the tunnel's detail page and clicking **Rotate token**.